Time units, the map from machine class to work center and cell, and other machining details are recorded by the `onboarding` skill of Claude for Manufacturing under `### Machining data` in the `## Plant context` block. A missing `### Machining data` heading does not stop the run: Claude is instructed to mention the gap a single time and continue. The skill in Anthropic's plugin that reads these details and gives this instruction is `data-consolidate`.